**Decision guide: does the ClickHouse Claude Code plugin cover the task?**

The ClickHouse plugin in the Claude plugin marketplace packages skills on ClickHouse best practices, rules and MCP (the Model Context Protocol) for Claude Code. The cases below match common needs against what its listing describes.

*The need is an analytical answer from data in ClickHouse Cloud.* The plugin covers this case. Users can run read-only SQL queries against their data, and the listing says that these give instant analytical answers.

*The need is to change data with SQL.* The query capability is described as read-only, meaning that queries retrieve data without altering it. A job that writes or modifies data falls outside that description.

*The need is to check on backups.* Monitoring service backups is one of the listed capabilities.

*The need is to see what ClickHouse Cloud is costing.* The plugin lets users review billing costs.

*The need is to look at how a ClickPipe is set up.* Users can inspect ClickPipe configurations. The listing's verb for this task is "inspect," alongside "monitor" for backups and "review" for billing.

*The need is ClickHouse best practices inside Claude Code.* That is the subject of the plugin's skills component, which ships together with the rules and MCP.

For the backup, billing and ClickPipe tasks, the mode of work is the same: the user asks in natural conversation.